Permission prompts in Claude for iOS are the requests that appear when Claude needs access to something like the calendar, location or reminder lists. If they don't appear, three checks apply. Confirm that the app for which Claude needs permission is installed and set up on the phone. Verify the iOS system permissions under Settings > Privacy & Security. Finally, make sure Claude for iOS itself has the necessary permissions enabled.